Two students planning a week-long agent project make a to-do list, and most of it is setup: somewhere safe to run code, a way to keep sessions alive, routing for tool calls. They wonder which items they could skip.

Adam Hnaien, co-builder of the factory-maintenance project ARIA at Anthropic's Built with Opus 4.7 hackathon, named four items his team did not have to build. Without Claude Managed Agents, he said, they would have spent the week building infrastructure that Anthropic already hosts: "a sandboxed Python environment, secure execution, session persistence, MCP dispatching." His team relied on Managed Agents for those pieces. "Instead, we spent that week building the product around that infrastructure," he said. That product was a system in which five agents watch live machine signals and write work orders when trouble appears.